A search of sandbox code that looks only for API keys can miss calls that the Claude API will refuse. In Claude Managed Agents (beta), the calls restricted for cloud sandboxes with `limited` networking can fail with more than one kind of credential. Besides API keys, the review should cover Claude API access tokens and any other Claude credentials that the code uses on those calls.